**Q: Am I right that with the Miro plugin I can just hand Claude Code a link to a board and it will read what's there?**

Yes. With the Miro plugin for Claude Code, you point Claude at any Miro board URL, and it can read both the structure of the board and its content. From there, the plugin's marketplace listing names three further things that Claude can do: summarize the board, turn it into polished deliverables, or generate working code from the designs on it. A board link can therefore lead to a short summary or to working code, depending on what you ask for.